**The `github_repository` session resource**

`github_repository` is the resource type that the Linear × Claude Managed Agents quickstart uses to mount a GitHub repository into a Managed Agents session container. It is passed in the `resources` array on `sessions.create`. The quickstart's CLAUDE.md lists it as the GitHub repo extension, offered after the base bridge works, and says to pull the exact shape, abbreviated below with `...`, from the `shared/managed-agents-*.md` docs of the `/claude-api` skill.

```
resources: [{type: "github_repository", ...}]
```